Step 2 of the Quick Start Workflow in Anthropic's warehouse skill skeleton, published June 3, 2026, is headed "Out of scope — escalate, don't guess". It lists five kinds of request that fall outside the skill: access requests, pipeline troubleshooting, stale dashboards, root-cause assertions, and product or pricing recommendations. For any of them, the skeleton tells Claude to redirect the person to the owning team and not to answer.